An AI safety researcher who applies for free Claude API credits should not expect a personal reply in every case. Applications arrive by the thousands every month, sometimes thousands in a single week, and Anthropic cannot answer each applicant individually while keeping the program sustainable. Unapproved submissions therefore get no individual response from the External Researcher Access Program, though Anthropic carefully reviews all entries.